The signaling handshake (`msg_type: 1`) is the first message sent by the Zoom plugin's low-level RTMS connection example, in Anthropic's knowledge-work-plugins repository. It goes out when the signaling socket opens:

```javascript
signalingWs.on('open', () => {
  signalingWs.send(JSON.stringify({
    msg_type: 1,
    protocol_version: 1,
    client_id: process.env.ZOOM_CLIENT_ID,
    meeting_uuid: idValue,
    stream_id: rtms_stream_id,
    signature: signature,
    media_type: 9  // AUDIO(1) | TRANSCRIPT(8)
  }));
});
```

Despite its name, the `meeting_uuid` field carries either a meeting UUID or a Video SDK session ID, whichever `idValue` holds.